**Q: I thought servers from `.mcp.json` or plugins got two seconds at most before the first turn. After I added an HTTP server in code, my Claude Agent SDK session waits much longer for them. Is that a bug?**

It's expected behavior. When `options.mcpServers` has a stdio, HTTP, or SSE server, the first turn waits up to `MCP_TIMEOUT`, 30 seconds by default, for Model Context Protocol (MCP) servers that come from a plugin or a settings file such as `.mcp.json`. Adding your HTTP server in code triggered this rule. The 2-second cap and the no-wait case apply only when `options.mcpServers` has no such server.

Two kinds of server follow their own rules first. An HTTP or SSE server with a cached tool list causes no wait, and a server providing your `permissionPromptToolName` tool gets up to `MCP_TIMEOUT`.